**Q: I'm packaging my first local MCP server for Claude Desktop. What is manifest.json for, and can I skip it?**

You can't skip it. An MCP Bundle (`.mcpb`) is a zip archive holding a local MCP server and a `manifest.json`, and Claude Desktop installs it in a single click. The manifest is required metadata that tells four things about your bundle: what it does, how to run it, which tools it provides, and what configuration it needs.

The MCPB CLI can generate the file for you. Install the CLI, create the manifest, then pack it together with your stdio server:

```bash
npm install -g @anthropic-ai/mcpb
mcpb init
mcpb pack
```